# Decision guide: which credential should manage the IP allowlist?

The Claude Admin API's IP allowlist endpoints (beta `admin-ip-allowlist-2026-10-22`) separate reading from replacing. The choice carries risk, because a credential able to replace the list can open it to all IPv4 addresses or shut out every covered system but its own. For a Claude Console organization, that reaches production API traffic.

**Claude Enterprise, read-only tool.** Give its Enterprise Admin API key the `read:ip_allowlist` scope.

**Claude Enterprise, tool that writes.** It needs `write:ip_allowlist`. Track this key separately from the person who made it, since it keeps working after its creator leaves or changes role.

**Claude Console, automated job.** Replacing the list takes an access token with the `org:admin` scope. If the job's platform has an identity provider, use WIF to get a short-lived token and avoid storing a key.

**Any stored key.** Put it in a secrets manager and delete it when you stop using it. Include Console Admin API keys that predate your use of this API.

The status code shows how a choice went wrong:

| Status | Cause |
| --- | --- |
| 401 | Credential missing, invalid, workspace-scoped, or created for a parent organization and not in one of its organizations |
| 403, no code | Enterprise Admin API key without the scope, or a linked account whose role can't manage the allowlist |
| 404 | Access token without `org:admin`, credential that doesn't match the organization type, missing beta header, or an individual Claude Console account |
| 403 or 404 | A cloud platform manages the organization, and the endpoints aren't available there |

An individual Console account has to set up an organization before it can use these endpoints.